Birdwatchers upload either a written description or a snapshot to a species-identification app. Its developer maintains a hand-edited list titled "models that can see pictures" and picks from it whenever a snapshot arrives.

The app can make that choice at runtime from real data. The list call of the Claude Models API returns all models along with their capabilities, so code can filter the results for whichever ability a request needs. Vision is reported under `image_input`. In the Python SDK, `capabilities` may be `None`, so the filter tests it first:

```python
can_see = [m for m in client.models.list()
           if m.capabilities and m.capabilities.image_input.supported]
```

Swapping the condition for `m.capabilities.thinking.types.adaptive.supported` selects models that support adaptive thinking instead. The app then sends the snapshot to the `id` of a model from the filtered result.